Installing Claude Code requires a command that fits the current shell. Switching to the Windows installer command clears `A parameter cannot be found that matches parameter name 'fsSL'` and `'bash' is not recognized as the name of a cmdlet`. Picking the install command meant for the shell that is open is the solution when the terminal prints `The token '&&' is not a valid statement separator` or `irm is not recognized`.